**Surely an API error comes back as a response object that I inspect?**

*Other HTTP clients I've used hand me the failed response and let me check it. I wrote my Claude API code in Java expecting the same, and my check never ran.*

The Anthropic Java SDK throws when a request fails. The exception is a subclass of `AnthropicException`, whether the cause is a connection failure or an error response from the API. Every exception for an error response extends `AnthropicServiceException`. All of these exceptions are unchecked, so the compiler gave you no warning.

```java
try {
    Message message = client.messages().create(params);
} catch (AnthropicServiceException e) {
    // The API returned an error response.
} catch (AnthropicException e) {
    // Another failure, such as a connection failure.
}
```